**Did my delete happen or not? The Compliance API gave 503, and `error.details.error_code` isn't there.**

The response can't settle that. On the project and file deletes for the new projects experience (`DELETE /v1/compliance/apps/projects/{project_id}` and `DELETE /v1/compliance/apps/chats/files/{claude_file_id}`), a 503 with no error code means that the delete might have run in part or in full. Treat the outcome as unknown and retry the call as you would after a timeout. Don't record the project or file as untouched, and don't record it as deleted, on the strength of that 503. This guidance is for the 503 that has no code. A 503 with the code `deletion_not_run` and `x-should-retry: false`, or with `organization_data_location_unknown`, is a different case and is excluded from the usual transient retry.